`anthropic.ThinkingConfigParamUnion{OfDisabled: ...}` is the Anthropic Go SDK form that disables thinking, Claude's internal reasoning, on a Claude API request.

```go
// field of anthropic.MessageNewParams
Thinking: anthropic.ThinkingConfigParamUnion{OfDisabled: &anthropic.ThinkingConfigDisabledParam{}},
```

Acceptance depends on the model and on effort, the parameter for cost-quality control. Claude Opus 5 takes it only at effort `high` or lower, and pairing it with `xhigh` or `max` returns a 400. Claude Opus 5.6, Claude Sonnet 5.6 and Claude Opus 5.5 return a 400 for it at every effort, so `Effort` under `OutputConfig` is lowered there instead.